Until 00:00 UTC on the first of the following month, requests from a Claude Platform on AWS organization keep failing once its calendar-month usage has hit the ceiling of its tier. Start, Build, and Scale each have such a monthly spend cap. Resending the request changes nothing, and the way to regain access sooner is a move to a higher usage tier. The failure that signals this state is the spend-cap error, returned as HTTP 429.